When Claude removes Outlook mail through the Microsoft 365 connector, the items land in Deleted Items: `outlook_trash_thread` moves a conversation there, `outlook_batch_delete_messages` moves multiple messages, and `outlook_delete_draft` moves a draft. A conversation comes back with `outlook_untrash_thread`. Drafts are written with `outlook_create_draft`, `outlook_create_reply_draft`, `outlook_create_reply_all_draft`, and `outlook_update_draft`. Categories are added or removed on one message with `outlook_modify_labels`, across a thread with `outlook_modify_thread_labels`, and on multiple messages with `outlook_batch_modify_labels`. On a work or school account with write tools enabled, every one of these requires `Mail.ReadWrite`.